A Claude Code skill that responds to `/skill-name` yet doesn't trigger from ordinary requests may have invalid YAML in its frontmatter, the metadata portion of `SKILL.md`. In that situation the body of the skill is loaded while the metadata comes through empty, which leaves Claude unable to compare a request with the skill's `description`. To see exactly what failed to parse, start Claude Code with `--debug`.